An IT administrator at an engineering firm already pushed Claude Desktop settings to the company's Macs and Windows PCs. When a group of engineers moved to Linux workstations, he wanted their copies of the app to follow centrally chosen settings too, without asking each person to set things up by hand.

For third-party (3P) deployments like his, Claude Desktop v1.17377.1 (2026-06-30) added managed configuration on Linux. Managed configuration means settings that an administrator provisions for the app. On Linux they went into this file:

```
/etc/claude-desktop/managed-settings.json
```

The file was to be owned by root. Claude Desktop validated it against the same schema as the macOS and Windows sources, so the administrator wrote the Linux settings to the schema he already knew from the other two platforms and placed the root-owned file on each workstation.